Omar maintains internal tooling and wants his plugin to run one action when a session opens and another just before any tool is used. He needs to know which moments he can attach to.

The create-cowork-plugin component schemas in Anthropic's anthropics/knowledge-work-plugins repository define hooks for this, written in JSON at `hooks/hooks.json`. Nine events are available. `PreToolUse` fires before a tool call executes and `PostToolUse` after it completes. `Stop` fires when Claude finishes a response, and `SubagentStop` when a subagent finishes. `SessionStart` and `SessionEnd` fire when a session begins and ends. `UserPromptSubmit` fires when the user sends a message, `PreCompact` before context compaction, and `Notification` when a notification fires.

Omar's two needs map to `SessionStart` and `PreToolUse`, which become keys in his `hooks/hooks.json` file.